**Is there a rule for predicting whether a zero-valued field shows up in the request? It looks random to me.**

There is. The Anthropic Go SDK follows the `omitzero` semantics of `encoding/json` in Go 1.24+, and body and query fields fall into three groups:

- **Always sent:** required primitives such as `int64` or `string`, and required `time.Time`. Their tag is `api:"required"` without `omitzero`.
- **Sent only if you set them:** `param.Opt[T]` fields, the type of most optional primitives, tagged `omitzero`. Setting `anthropic.Int(0)` sends the zero.
- **Left out, even when required:** maps, slices, string enums such as `Model`, and structs other than `time.Time`, all tagged `omitzero`.

So the field's type and tag decide the outcome, and being required doesn't guarantee that a zero value is sent.